The Binder Gauntlet guide from Anthropic lists four things not to send in a binder design session: patient-derived sequences or data, protected health information (PHI), sequences or structures the user has no right to process, and anything outside the declared use case. It adds that during the beta, no Business Associate Agreement (BAA) covers the program. PHI workloads are therefore out of scope, and an organisation set up under a BAA cannot receive a grant.